`AsyncTools` is a field of `anthropic.BetaSessionNewParams` in the Go SDK for Claude Managed Agents, and it enables async tools for a session as that session is created. The field takes an `anthropic.BetaManagedAgentsSessionAsyncToolsParamsUnion`. Pointing the union's `OfEnabled` variant at an empty `anthropic.BetaManagedAgentsSessionAsyncToolsEnabledParams` turns the feature on in the `client.Beta.Sessions.New` call.

```go
AsyncTools: anthropic.BetaManagedAgentsSessionAsyncToolsParamsUnion{
    OfEnabled: &anthropic.BetaManagedAgentsSessionAsyncToolsEnabledParams{},
},
```